**Listing what the vendor covers for a tunnel deployment**

When you write down who does what for private Model Context Protocol (MCP) servers exposed to Claude, three lines go under Anthropic's name. It limits Claude's requests to tunnels that your organization owns, it checks your CA certificate ahead of any connection to your proxy, and it controls access to the tunnel. That list is Anthropic's half of the shared responsibility model for MCP tunnels on Claude Platform, which are in research preview.